**How to Build and Send an Email with the Constant Contact App in Claude**

These steps follow the workflow that the Constant Contact app's Claude marketplace listing describes.

1. **Describe the email.** Tell the app in chat what email you want. From that description, the Constant Contact app writes the HTML and shows you a live preview of it.

2. **Review the preview.** Look at the rendered email and decide what should change.

3. **Revise in chat.** Give your feedback in the conversation, make edits and preview the email again. Keep going round this step until the draft matches what you had in mind.

4. **Connect an account when you are ready to send.** Sending goes through a Constant Contact account. You can connect one you already have or create a new one.

5. **Import the email.** With the account in place, import your email into Constant Contact to reach your audience.

The listing ties the account step to the moment you are ready to send, after the describing, previewing and editing.

For the audience side of a campaign, the app includes three list and contact tools: `createList`, `putList` and `bulkImportContactsJSON`. Two of those names refer to lists, and the third refers to importing contacts in bulk as JSON. The listing states the names without describing their parameters.